**Giving the writer agent feedback it can act on**

A writer agent revising a failed draft has nothing to go on except the explanation its grader sends back. That explanation is most usable in a fixed shape: a single scoreboard line, followed by a bullet for every failure that names the problem and the fix. The rubric is the place to require this shape. For Outcomes in the Claude Managed Agents beta, the principle is called mandating the feedback format.